**Q: All I have is the channel ID that Slack uses. Can I look up that one channel's Claude Tag setup in Terraform, and what happens if nobody has set it up yet?**

You can, provided you also have Slack's identifier for the workspace. The `anthropic_beta_claude_tag_slack_channel` data source in the Anthropic Terraform provider accepts an optional `slack_channel_id` inside `find_one_by`, alongside the required `slack_workspace_id`:

```hcl
data "anthropic_beta_claude_tag_slack_channel" "example" {
  find_one_by = {
    slack_workspace_id = "T0123ABCD"
    slack_channel_id   = "C0456EFGH"
  }
}
```

`slack_channel_id` is Slack's identifier for one channel of that workspace, as in the channel object's `slack.channel_id`. It is not the channel object's `id`, which starts with `slch_`. With `slack_channel_id` given, `data` holds that channel alone, or nothing when the channel is not set up.